**Is there a Haiku model I can compare effort levels on? And what else is on the list?**

There is one Haiku model, `claude-haiku-5-5`. It's among 19 Claude models supported for comparing effort levels, where effort sets how many tokens Claude spends on a response. The other 18 are:

- `claude-opus-4-5-20251101`, `claude-opus-4-6`, `claude-opus-4-7`, `claude-opus-4-8`, `claude-opus-5`, `claude-opus-5-5`, `claude-opus-5-6`
- `claude-sonnet-4-6`, `claude-sonnet-5`, `claude-sonnet-5-5`, `claude-sonnet-5-6`
- `claude-fable-5`, `claude-fable-5-1`, `claude-fable-5-2`
- `claude-mythos-preview`, `claude-mythos-5`, `claude-mythos-5-1`, `claude-mythos-5-2`

A place on this list doesn't mean a model offers every level. Levels differ by model, so check which models support `max` and `xhigh` and drop any level that yours lacks.